**A Claude Code session, hook by hook**

Hooks are user-written shell commands that Claude Code runs automatically at particular events. Anthropic's December 11, 2025 article on configuring hooks lists eight events spanning a session from startup through tool execution to completion.

**Session opens.** SessionStart fires when a new session begins or an existing one resumes. Whatever its script outputs is added to the conversation context, so Claude begins with that information already loaded.

**The user submits a prompt.** UserPromptSubmit fires, and it can inject sprint context, validate the request or add dynamic context.

**Claude picks a tool.** PreToolUse fires after the choice but before the tool executes. The script can approve the planned action, block it, ask for user confirmation or change the parameters. The article calls this the most commonly used hook.

**A permission dialog is about to appear.** PermissionRequest fires before the user sees it.

**The tool succeeds.** PostToolUse fires immediately after a tool completes successfully, and its script receives information about what happened, tool output included.

**Context needs space.** PreCompact fires before Claude compacts the conversation.

**A subagent finishes.** SubagentStop fires when a subagent completes, and it is used to validate the subagent's output or trigger follow-up actions.

**Claude finishes responding.** Stop fires, offering a point to verify task completion, run tests or generate summaries.

The full set in the article is therefore PreToolUse, PermissionRequest, PostToolUse, PreCompact, SessionStart, Stop, SubagentStop and UserPromptSubmit.